**Two kinds of research in Rampify, compared**

Rampify, a Claude marketplace plugin for SEO (search engine optimization) and AI search visibility, lists two research activities: Discovery research and content planning from real demand. They start from different material and end in different records.

**Starting point.** Discovery starts from the questions a buyer would ask, written fresh in the conversation with Claude. Content planning starts from keyword volumes researched for the user's market.

**Organizing method.** In Discovery, six playbooks shape the questions: category visibility, comparisons, scenarios, developer workflow, narrative and market opportunity. In content planning, keywords are clustered by the page that should rank for them.

**What is examined.** Discovery looks at the answers that Claude gives to the buyer questions. Content planning weighs each need against what Google and its AI Overview already show.

**Result.** After Discovery, Rampify has recorded whether the user's business came up and which sites were cited. After content planning, the user files a content spec, a list of what the page must cover.

**Tool names.** Discovery's six tools share a prefix: `discovery_submit_prompts`, `discovery_submit_clarify_answers`, `discovery_submit_subagent_results`, `discovery_submit_profile_enrichment`, `discovery_record_keywords_derived` and `discovery_record_filed_spec`.

A user asking whether their business appears in answers to buyer questions would run Discovery. A user asking what a new page should contain would plan content from keyword demand.